**Guaranteeing that Claude's JSON matches a schema**

An application that needs Claude's JSON to conform to a given schema cannot use prefill (closing the request with an assistant message such as an opening brace) on a current model. Claude Opus 5.5, Claude Sonnet 5.5, Claude Fable 5.1, and Claude Haiku 5.5 all return a 400 for that kind of request. The way to get schema-matching JSON from them is to supply the JSON schema through `output_config.format`, the setting for the feature named structured outputs.